Chain 3, "Morning plant pulse", is the scheduled chain in Anthropic's Claude for Manufacturing plugin that runs the `daily-production-report` skill overnight. The skill says Chain 3 is unaffected in any meaningful way when no CMMS (maintenance system) connector is live, because the chain is an overnight batch and export cadence is already the right cadence. In that case the report's freshness banner names maintenance as export-sourced, so nobody assumes the data is live.